While adapting a sandbox policy for his own agent, a graduate student wonders whether a forbidden request will be stopped or merely written down. He started from the NVIDIA OpenShell demo for Claude Managed Agents in anthropics/claude-quickstarts.

The `network_policies` part of that demo's `policy.yaml` has one rule. `/usr/local/bin/ant` and the processes it starts can send six method and path pairs to `api.anthropic.com:443`. Those six are the routes that the worker, `ant beta:worker run`, calls for an agent with no skills and no memory store, and the file says what each one is for.

His answer depends on one setting:

```yaml
enforcement: enforce
```

With it, OpenShell blocks any other request to that host. OpenShell's default is `audit`, which logs a violation and lets the request through. A rule he leaves at the default records violations without stopping them.